Before a pilot, a systems analyst at a contract manufacturer lists the plant's software and asks which of it can feed Claude directly instead of through exported files.

The Claude for Manufacturing plugin works with four connectors, once they are connected:

- **Microsoft 365** supplies documents, mail and the landing folder for scheduled exports.
- **Oracle NetSuite** supplies ERP records.
- **Infor M3** is the other ERP option. A plant connects one of the two.
- **Autodesk Fusion** covers CAD and CAM.

Installing the plugin does not connect these, as each needs an action from the user. If the analyst says "set us up", the `onboarding` skill asks which systems the plant uses and tests the four that the plugin works with. Eleven of the twelve skills still run with no connectors.